"We'll need the expensive model to fit a whole repository," says the tech lead of a codebase-explainer tool that currently runs on Claude Sonnet 5.5. A teammate checks, and finds that paying more buys no extra room.

Claude Sonnet 5.5 has a 1M-token context window and a 128K-token output limit on the synchronous Messages API. Claude Fable 5.2, Claude Opus 5.6, Claude Sonnet 5.6, and Claude Haiku 5.5 have exactly the same two limits. Base price per million tokens is where they part:

| Model | Input / output |
| :-- | :-- |
| Claude Fable 5.2 | $8 / $40 |
| Claude Opus 5.6 | $4 / $20 |
| Claude Sonnet 5.6 and Claude Sonnet 5.5 | $2 / $10 |
| Claude Haiku 5.5 | From $0.10 / $0.50 |

Repository size therefore gives the team no reason to prefer one of these five over another.